**Restricting the tool calls a Claude Code mod makes**

Deny rules and organization policy are what still apply when a Claude Code mod calls a tool itself. An ask rule won't produce a prompt for such a call, and none is raised in `dontAsk` or `-p` runs either. This behavior began with Claude Code 2.1.321 on November 9, 2026, and it covers the calls that mods make through `$.tool.call` and `$.mcp.call`.